Helen has a two-chair hair salon and is about to sign a new lease and file her taxes in the same month. She wonders whether an AI assistant means she can skip her accountant and her lawyer this year.

The README for Anthropic's Small Business plugin, which gives Claude 44 skills for running a small business, answers this with a warning. The plugin "assists with small business workflows but does not provide financial, tax, legal, or HR advice." It adds that all outputs should be reviewed by the user and, where appropriate, by a qualified professional before use. Helen can ask Claude to "Review this contract" or help with "Taxes," but she should read what comes back herself and, where appropriate, take it to her lawyer or accountant before she uses it.